**Anatomy of a custom hillclimb results page**

The eval workflow in the Claude API skill includes a hillclimb: a series of rounds in which a session proposes a change to the app under test, producing a new variant that is scored on a set of cases. A builder turns the run into `report.html`. Any additional results page is a separate, self-contained HTML file with its own name, and it follows a fixed order: variants first, then cases.

The variant table answers the question of which change worked. Each variant gets one row holding a one-line description of its change, its held-out score (the score on cases kept hidden from the proposing session) with the interval, its train score, and the guardrail and cost columns carried over from the hillclimb status table. The best variant is marked.

Below it, the case table shows where the scores came from. Each case occupies one row, with the score of every variant side by side and the rises and falls marked. The table is either sortable or grouped by the first tag of each case, `tags[0]`, with a mean for each group.

Scores in an eval carry noise, and the page says so in ordinary language. The interval, or the words "within noise", sits directly beside the score that it qualifies. Colour and bold type are reserved for changes that clear noise, so a small wobble between two variants stays visually plain.

A chart is not required. When the author does draw one, its content is limited to what was tried in each round, plotted in the order of the rounds.